**I've been using `query()` for everything in the Python Claude Agent SDK. When is `ClaudeSDKClient` actually worth it?**

Reach for `ClaudeSDKClient` when later steps depend on earlier ones. It is stateful, meaning it maintains the conversation across queries, whereas `query()` creates independent, stateless sessions. Choose it for multi-turn investigations that build on previous findings, for refining research iteratively, and for complex analysis that needs sustained context.

```python
async with ClaudeSDKClient(
    options=ClaudeAgentOptions(allowed_tools=["WebSearch", "Read"])
) as research_agent:
    await research_agent.query("Analyze the chart in research_agent/projects_claude.png")
    async for msg in research_agent.receive_response():
        print(msg)
    await research_agent.query("Search for recent data that validates these findings.")
    async for msg in research_agent.receive_response():
        print(msg)
```

The second query remembers the chart analysis. With images, raise `max_buffer_size` in `ClaudeAgentOptions` above its 1MB default to avoid buffer overflow errors. Keep `query()` for independent questions.